Does the application stream, can it rely on a beta feature, and is its model on the supported list? Those questions need answers before a team plans to cut Claude API costs by letting the model see its token allowance and pace itself. The feature that does this, the task budget, is still in beta and requires streaming. Since some current Claude models do not have it, the model check comes ahead of any integration work.